**Chunking and embedding: RAG steps one and two**

Chunking is the first step of a RAG (retrieval-augmented generation) pipeline with Claude: it breaks a source document into manageable pieces of text. Embedding is the second step, in which an embedding model converts each chunk into numbers. In Claude Academy's RAG walkthrough, the document yields two chunks, a Medical Research section and a Software Engineering section, and each one receives its own numerical embedding.